**Creating a Workspace programmatically with the Claude API**

An organization that wants to add a Workspace through code sends a POST request to the path `/v1/organizations/workspaces`. That operation is called Create Workspace and is part of the Claude API's beta organization endpoints. Neither of its two headers is mandatory. Beta values go in `anthropic-beta` as an array, while `anthropic-version` carries a single string.